**Picking an identity input in Claude Code self-hosted environments**

Choosing a machine image based on who created a session is an orchestrator-side decision, and unverified plain variables like `CLAUDE_RUNNER_ACCOUNT_ID` are meant for it. An internal service that cannot take the runner's environment on trust needs proof it can check cryptographically by itself, which comes from the Anthropic-signed JWT in `CLAUDE_CODE_SESSION_ACCESS_TOKEN`. Services can't verify the default token of a session behind a self-hosted Agent Proxy; the runner must be registered directly for that. Self-hosted environments are a public beta offered on Team and Enterprise plans.